**What does `ask` mean on a custom tool call in Claude Managed Agents? First time seeing it.**

`ask` is a value of `evaluated_permission`, a field on the event that requests one of your custom tools (the tools your own application executes). It means the call needs a confirmation before the tool runs. The order is fixed: read `evaluated_permission`, confirm the call, and only afterwards execute the tool and send its result. The same check catches `deny`, which you neither run nor answer.

One detail for Go users: the session tool runner created with `client.Beta.Sessions.Events.NewToolRunner` executes allowed calls and sends their results, but it doesn't send confirmations. Handling `ask` stays in your own event loop, running beside the runner.